**Consulting another team's code and timing a morning job**

Midway through a Claude Code cloud session, Rafael, a mobile developer, needs Claude to look at the backend team's private repository. His GitHub account can read it but cannot push to it.

The Claude Code 2.1.283 release improved adding a repository to a running cloud session. A private repository that the user's GitHub account can read but not push to now attaches for reading, which covers Rafael's case.

Afterward he sets up a routine to run every morning and sees a suggested time slightly after the hour. This also came with 2.1.283: new routine schedules default to a few minutes past the hour. A note explains that routines set exactly on the hour can start several minutes late.